`ShadingType.CLEAR` is the shading type that the `docx-js.md` tutorial, in the resume-generator demo of anthropics/claude-agent-sdk-demos, says to always use for table cells in the `docx` JavaScript library. The tutorial rules out `ShadingType.SOLID` because it causes a black background. On a `TableCell`, the type is paired with a fill color in the `shading` property:

```javascript
shading: { fill: "D5E8F0", type: ShadingType.CLEAR }
```